Travellers who want to search for an Accor hotel and book it with Claude's help have a marketplace plugin made for that purpose. The way in is a description: the user says what kind of experience they want in the ALL Accor app using Claude. The plugin is called ALL Accor, and its page in the Claude marketplace is claude.com/marketplace/plugins/all-accor.